**The three-question staff check-in before a Claude AI use policy**

The staff check-in is an anonymous form with three questions that a nonprofit's Claude admin sends out before drafting an AI use policy. People get 3-4 days to answer. On the Claude Team plan it goes to all staff, and on Enterprise it goes through team leads. Leadership and staff usually see AI use differently; the check-in closes most of that gap and produces raw material for the policy.